During Simulator development, an API key is the right credential for an iOS or macOS app that calls the Claude API. The Simulator can't attest an app, and the same is true of any hardware that has no Secure Enclave. Attestation needs a physical device, which is a requirement of App Attest, the method by which installed apps authenticate to the Claude API without shipping a key.